**Q: We manage several hundred trademarks and patents. Could the claude-for-legal portfolio skill take over from our docketing vendor?**

The skill says no for a portfolio of that size. The portfolio skill in the ip-legal plugin of Anthropic's claude-for-legal repository states that it does not replace an IP management system for multi-hundred-asset portfolios. Systems such as Anaqua, CPA Global, Clarivate and Alt Legal have direct registry feeds, deadline automation and annuity payment services. The skill describes itself as best suited for smaller portfolios, or as a lightweight layer that surfaces what the system of record shows. The second role is the one that fits a team with several hundred assets.